**I like Sonnet for everyday coding. Which advisor should I put behind it in Claude Code: Opus, Fable, or another Sonnet?**

It depends on what you want from the advisor, the second model Claude consults at key moments:

* **Opus:** Sonnet does the routine work and escalates planning, ambiguous failures and completion checks to Opus.
* **Fable:** you get Fable's guidance at decision points without running Fable throughout. This requires Fable access.
* **Sonnet:** a lower-cost second opinion that catches routine oversights.

Check versions, because the advisor must rank at or above the main model. Sonnet 5.5, for instance, accepts Opus 5 or later but not Opus 4.8. The advisor is deprecated, and Anthropic recommends choosing a single strong model with `/model` instead.